Registering an issuer and a rule for Claude API access requires knowing how your platform hands out identity JWTs and which claims they carry. Anthropic covers that per platform, together with the issuer and rule settings to register. If your workloads get identity from Okta, SPIFFE, Kubernetes, Microsoft Entra ID, Google Cloud, GitHub Actions, AWS or Idira Secure Workload Access, there is a Workload Identity Federation provider guide for it.